**Q: I'm writing my first tool for Claude. Is there any evidence that it helps to say what the tool *can't* do in its description?**

The Claude Cookbook "Tool evaluation" notebook (September 10, 2025) offers one example. Its Python agent loop, configured with `model = "claude-sonnet-4-6"`, asks the agent to give feedback on the tools after each task. On the standard deviation task in the sample report, the agent noted that the calculator tool lacked a description of its capabilities and limitations. It said it would have been helpful to know in advance that `sum()`, `std()`, `round()`, `int()` and math library functions were not supported. Without that information, the agent met several errors while trying those functions, and the task took 10 calculator calls.